**Questions and answers about the PlayMCP listing on claude.com**

*What can a user put in the toolbox with PlayMCP?*

According to the PlayMCP listing in the Claude marketplace, a user can add a variety of MCP servers to their toolbox. Kakao services that are registered in PlayMCP are named as being among them.

*Is PlayMCP limited to Kakao services?*

The listing does not describe it that way. Its wording is "a variety of MCP servers, including Kakao services registered in PlayMCP", so the registered Kakao services are one part of a broader selection.

*How are the servers used after they have been added?*

They are used through the Connector, the listing says. In its terms, the toolbox is where servers are added, and the Connector is the means by which the user then uses them.

*How does the marketplace page summarize PlayMCP?*

Under the name PlayMCP, the page carries the short description "Connect and use PlayMCP servers in your toolbox".

*Where is the listing, and what action does it offer?*

It sits in the plugins part of the Claude marketplace, at https://claude.com/marketplace/plugins/playmcp. The page shows an option labeled "Add to Claude", and that link opens in a new tab.